Every so often, a payroll vendor's assistant quits in the middle of a month-end run. The logs show a brief API overload at a moment when the slow payroll job was still going. The assistant uses async tools on the Claude Messages API, where the application answers a slow call with `status: "running"` and sends the result in a later request. If the loop ends on a short overload, that result isn't delivered.

Raising the client's retry count to 10 helps the loop survive. Four SDKs set it in the constructor.

TypeScript:

```typescript
new Anthropic({ maxRetries: 10 })
```

C#:

```csharp
AnthropicClient client = new() { MaxRetries = 10 };
```

PHP:

```php
new Client(requestOptions: ['maxRetries' => 10])
```

Ruby:

```ruby
Anthropic::Client.new(max_retries: 10)
```

PHP nests the value inside `requestOptions`, and Ruby spells it `max_retries`.